# `sso_second_factor_magic_link` (Claude Compliance API activity type)

`sso_second_factor_magic_link` is an activity type in Anthropic's Compliance API. It records that an SSO (single sign-on) second factor magic link was used. `GET /v1/compliance/activities` returns it as an `SSOSecondFactorMagicLink` object. The object carries an `actor`, along with the optional fields `type`, `id`, `created_at`, `organization_id` and `organization_uuid`; the last two may be `null`. It has no further fields specific to the magic link.